IP validation in the proxy of a Claude Enterprise MCP tunnel should stay on, even when the log shows `IP validation failed`. Respond by checking what the MCP server's hostname resolves to, either on the proxy's host or, on Helm, from a pod in the cluster:

```bash
dig +short docs-mcp.example.corp
```

Allow another address range only if the address that comes back is legitimate. A research preview tunnel needs release 3.0.0 or later for these instructions to apply.